**Our code is spread over several repositories. Did Anthropic ever plan for the Claude Code GitHub Action to handle more than one at a time?**

It did. The roadmap written for the action's beta, stored as ROADMAP.md in anthropics/claude-code-action, listed "Cross-repo support" among the items on its path to `v1.0`. The stated goal was to enable Claude to work across multiple repositories in a single session. In the roadmap this appears as a planned feature and is not one of the two struck-through items. The document also cautions that its items are not necessarily in priority order and that the plan is subject to change based on user feedback and development priorities.